Two headers go on a compliance request from an organization that authenticates with an Admin API key or a Compliance Access Key. One is `x-api-key`, which carries the key. The other is `anthropic-version`, which belongs on every call and names an API version:

```bash
-H "x-api-key: $ANTHROPIC_COMPLIANCE_ACCESS_KEY" \
-H "anthropic-version: 2026-10-21"
```

For these organizations the host is `https://api.anthropic.com`. The path begins with `/v1/compliance/`, the prefix shared by every endpoint of Anthropic's Compliance API.